# How to predict an invalid managed key on a fleet with mixed Claude Code versions

The same mistake in managed settings, the policy your organization deploys to developers' machines, can have opposite results depending on the installed Claude Code version. Work through these thresholds.

**1. Separate machines at v2.1.267.** This release is the minimum for the fallbacks on `allowedHttpHookUrls`, `httpHookAllowedEnvVars`, and `allowedChannelPlugins`. From that version, an invalid value is enforced as an empty managed allowlist until fixed, and a lone invalid entry is stripped with the rest enforced. Older machines drop the whole key if the value or any entry is invalid.

**2. Work out what an empty list means.** For `allowedChannelPlugins`, no channel plugin passed to `--channels` gets in. The two HTTP hook keys merge across settings files, so they aren't fully shut: a hook still runs when a user, project, or local settings file lists its URL, and a header variable is still interpolated when one of those files names it.

**3. Separate machines at v2.1.277.** Here an invalid `strictKnownMarketplaces` turns into an empty allowlist that admits no marketplace source. An entry that is invalid or unenforceable, for example a `hostPattern` regex that fails to compile, is removed and the valid entries apply. Earlier versions discard the key entirely when its value or any entry is invalid.

**4. Separate machines at v2.1.282.** On this version or later, `strictPluginOnlyCustomization` counts as `true`, which locks all four surfaces, whenever the value is neither a boolean nor an array. Array entries that the version doesn't recognize as a surface lock nothing, so read the status note that counts them and look for typos.

**5. Confirm.** Run `claude doctor` on a machine from each group to list the invalid entries.